# Reference card: size limits to set when upgrading self-hosted Claude Managed Agents to 0.20.0

Six numeric settings deserve a decision before the upgrade. Each one applies only under the condition shown.

| Setting | Value | Upgrading from | Condition |
| --- | --- | --- | --- |
| `egress.gateway.resources.limits.memory` | `1Gi` | 0.17.0 or earlier | Kubernetes with the egress gateway, when passing `--reuse-values` or when the sandbox values file has a lower limit |
| `compaction.summary_triggers` | 60% of the context window, in tokens, for each model ID | 0.17.0 or earlier | A model gateway, proxy, or inference provider refuses compaction requests |
| `limits.max_event_read_bytes` | Above the session's event size | 0.16.0 or earlier | A session holds hundreds of megabytes of events |
| `mcp.max_result_bytes` | `102400` | 0.16.0 or earlier | Agents use MCP servers |
| `max_tokens` under `models.settings` | `64000` | 0.16.0 or earlier | `claude-opus-4-6` or `claude-opus-4-7` through a model gateway or Amazon Bedrock, if 128,000-output-token requests are refused or throttled |
| `CMA_SANDBOX_WORKSPACE_KEEP` in `.env` | Such as `3d` | 0.16.0 or earlier | Docker Compose, to shorten how long workspaces stay |

The consequences of skipping a row differ. An egress gateway with less than `1Gi` can run out of memory and cut off sandboxes. Missing summary triggers make long sessions fail. A session with an oversized event history can end permanently, and the higher read limit must come with more server memory; 10,000 turns take about 140 MB.

The MCP value keeps the old 100 KiB cap on a stored result, since a larger result can end its session permanently after a rollback. It's temporary: remove it once 0.20.0 is certain to stay and servers have memory for results of up to 8 MiB.

The Compose setting is optional. Each session's `/workspace` usually stays for 7 idle days, so leave disk space for it.